**`CLAUDE_CODE_RETRY_WATCHDOG_MAX_USAGE_LIMIT_WAIT_MS`**

`CLAUDE_CODE_RETRY_WATCHDOG_MAX_USAGE_LIMIT_WAIT_MS` is an environment variable added in Claude Code 2.1.301 on October 15, 2026. It works with unattended retry mode, which is the mode tied to `CLAUDE_CODE_RETRY_WATCHDOG`. With it, a request that hits a usage limit whose reset is too far away is ended, instead of Claude Code waiting for the reset.